**I don't want a recap of who argued what in an 80-message thread, I want the result. How do I word that for Claude Cowork?**

Ask for what was "actually decided." In a decision-log prompt, that phrase is a request to skip the deliberation, so you are asking Claude for the outcome, the owners and the open questions with the back-and-forth left out. The suggested Claude Cowork prompt opens with it: "Tell me what was actually decided, who owns each next step with the date they committed to, and what's still open or contested." For a pricing thread, that points Claude at the price the team settled on rather than each proposal along the way.